Late in a sprint, Kenji finds sample code that manages small-group rooms in a Zoom web meeting and wants to paste it into his team's coaching app. The sample calls methods on `ZoomMtg`, while his app is built on `ZoomMtgEmbedded`.

Those names belong to different view types of the Zoom Meeting SDK for web: `ZoomMtg` is Client View and `ZoomMtgEmbedded` is Component View. The Component View breakout rooms reference in the partner-built Zoom plugin, found in Anthropic's knowledge-work-plugins repository, notes that Client View examples often show breakout room API methods on `ZoomMtg`. It also warns "don't assume parity": the needed API has to be confirmed for the specific view in use.

For Kenji, the sample is not proof that Component View has the same method. He identifies his exact SDK version and view, then checks the feature support table in `meeting-sdk/web/component-view/SKILL.md`.